**Set Up Slack Channel on an existing channel**

Set Up Slack Channel, an endpoint of the Claude Tag API (beta, Claude Enterprise organizations only), also accepts a Slack channel that is already set up, meaning one that already has a Claude Tag settings record. It returns that channel, applies whichever settings the request includes, and leaves every other setting unchanged. The response status is `200`, which is also the status that a brand-new setup returns.